The `schedule` of a Claude Managed Agents scheduled deployment (beta header `managed-agents-2026-04-01`) uses two fields to say when the agent runs. `expression` holds standard POSIX cron with five positions in the order `minute hour day-of-month month day-of-week`. `timezone` holds an IANA identifier, for example `"America/Los_Angeles"`. The following value, passed to `client.beta.deployments.create` in the Python SDK, sets minute 0, hour 20 and day-of-week 5 in New York time:

```python
schedule={
    "type": "cron",
    "expression": "0 20 * * 5",
    "timezone": "America/New_York",
}
```